**`compact-2026-09-04`**

`compact-2026-09-04` is the beta header that background compaction requires. Background compaction, also called async compaction, has a summary written while the conversation carries on with its full history. It belongs to the Claude Messages API, is in beta, and works on select models only. The Python SDK takes the header through `betas`:

```python
import anthropic

client = anthropic.Anthropic()
summary = client.beta.messages.create(
    model="claude-opus-5-6",
    max_tokens=16000,
    betas=["compact-2026-09-04"],
    messages=history.copy(),  # history: the conversation so far
    compaction={"type": "summarize"},
)
```